**We're about to give staff unified Claude on our Enterprise plan. Should we try it on a few people first? If so, who, and for how long?**

A pilot is optional, but it gives you your own numbers. Unified Claude combines chat and Claude Cowork in the same conversation, so spend may change. Giving it to a small set of members first lets you analyze their usage and extrapolate to the wider Claude Enterprise organization. Consider monitoring usage and gathering feedback for two weeks, then expanding in waves.

Pick a group that looks like your organization. Include a mix of functions, and include members who have used Cowork alongside members who haven't. Before the pilot starts, decide what you want to learn and use that to choose which data sources to have in place.